**Q: Ticket says "get Claude Opus 4.6 calls off the deprecated thinking config." I've never touched this code. What actually changes?**

The deprecated config is extended thinking, the mode with a fixed token budget. Moving a Messages API request to adaptive thinking takes three edits:

1. Delete `budget_tokens`.
2. Set the `thinking` type to `"adaptive"`.
3. Pick an effort level, which becomes your control over depth and cost.

In the Python SDK, the `thinking` argument changes like this:

```python
# before
thinking={"type": "enabled", "budget_tokens": 10000}

# after
thinking={"type": "adaptive"}
```

Some behavior changes with the migration, so retest your Claude Opus 4.6 prompts and don't treat the edit as cosmetic. The old form is deprecated on Claude Opus 4.6, and Claude 4.7 and later models reject it with a 400 error.